To be thorough, the developer of an amateur-astronomy logbook wrote a helper that attaches the same "only if unchanged" object to every add, edit and removal of the agent's observing notes. That uniform approach doesn't match Claude Managed Agents (beta), where the notes are memories (text documents in a memory store) and each operation treats content hashes differently.

- **UpdateMemory** is the only one that accepts a `precondition` object, `{"type": "content_sha256", "content_sha256": ...}`. A mismatch returns `409` `memory_precondition_failed_error`.
- **DeleteMemory** has its own optional parameter, `expected_content_sha256`.
- **CreateMemory** accepts no `precondition`. If the `path` is already occupied, it returns `409` `memory_path_conflict_error`.

The helper therefore needs three branches: the object for edits, the hash under `expected_content_sha256` for removals, and neither for new notes. All three calls use the `agent-memory-2026-07-22` beta header.